# Scenario: Scoping One Quarter

A hypothetical product manager has six candidate items for the coming quarter and applies the guidance of the `roadmap-update` skill from Anthropic's Product Management plugin.

She first divides the team's capacity. The skill's healthy allocation for most product teams gives 70% to planned features that advance strategic goals and 20% to technical health, which includes tech debt, reliability, performance and developer experience. It keeps 10% unplanned for urgent issues, quick wins and other teams' requests. The ratios can be adjusted to team context.

Next she sorts the items with MoSCoW, a framework the skill suggests for scoping a release or quarter, for negotiating with stakeholders about what fits, and for forcing prioritization conversations. Two items are Must have, non-negotiable commitments whose absence would make the roadmap a failure. Two are Should have, since they are important and expected but delivery is viable without them. One is Could have, desirable yet clearly lower in priority, and it enters only if capacity allows. The sixth is Won't have, and she still lists it so that its exclusion from this period is clear.

One Must have item is waiting on work from the platform team, so she runs through the skill's four ways to reduce a dependency. Her team could build a simpler version that does not need the platform work. It could proceed in parallel by using an interface contract or a mock. The sequence could change so that the dependency lands earlier. Her own engineers could also take the work over, which would remove the cross-team coordination.